# Briefing: What a Reviewer Receives from the DCF Command

**The command.** `commands/dcf.md`, in the financial-analysis vertical plugin of Anthropic's repository anthropics/financial-services, defines a slash command whose description is "Build a DCF valuation model with comps-informed terminal multiples". A user passes a company name or ticker; without one, Claude is to ask "What company would you like to value?" The repository's README says its agents draft analyst work product for review by a qualified professional and do not make investment recommendations.

**What goes into the model.** Using the dcf-model skill, Claude is told to collect historical financials and market data, project revenue under Bear, Base and Bull cases, and model operating expenses and free cash flow. It then derives WACC (weighted average cost of capital) through CAPM (the capital asset pricing model), discounts the cash flows, computes terminal value, and bridges to equity value and an implied share price.

**The deliverables.** Two are .xlsx files: a comps spreadsheet of peer trading multiples, and the discounted cash flow model with its three scenarios, sensitivity tables (WACC vs terminal growth, for example) and a valuation summary giving implied upside or downside. A summary accompanies them, covering key valuation drivers, the way comps shaped the analysis, and risks and sensitivities to watch.

**The summary's layout.** The command's example template, which holds only placeholder and sample figures, has four parts:

- *Comparable Companies Analysis* lists the peer group and the median EV/EBITDA and EV/Revenue multiples with ranges.
- *DCF Valuation (Base Case)* gives implied share price, current price and implied upside.
- *Valuation Cross-Check* compares implied EV/EBITDA and P/E with peer medians and states terminal value as a share of enterprise value.
- *Key Assumptions* records revenue CAGR, terminal EBITDA margin, WACC and terminal growth.